**Which role reports a tool's output?**

Although no customer typed it, the output of an application-run tool enters a Claude conversation under the role `"user"`. That message's `content` is a list rather than a plain string. To tie the output to the request that caused it, Anthropic's Python insurance chatbot reads `id` from Claude's `tool_use` block (the tool request) and repeats it as `tool_use_id`. The output itself is formatted into a string:

```python
{"type": "tool_result", "tool_use_id": tool_use_id, "content": f"{result}"}
```

This dictionary, the single item in the list, is the `tool_result` block.